Copying only the tool call out of Claude's response leaves a required piece out of the next Messages API request. In an example with `claude-opus-5-6`, the call is preceded by a block that has no readable text:

```json
{ "type": "thinking", "thinking": "", "signature": "EosnCkYICxIMMb3L" }
```

The follow-up request includes it exactly as received, `signature` and all, before the `tool_use` block in the `assistant` message. This is the `thinking` block, and during tool use it is required even when its text is empty.